**What a Live Preview Promises in Claude Managed Agents**

A Claude Managed Agents session (beta) normally delivers assistant text as a buffered `agent.message` event, emitted after the model request that produced it finishes. Live previews let a client show that text earlier. A stream connection that opts in receives an `event_start` announcing the upcoming event's `id`, followed by `event_delta` events that carry fragments of text.

The usual client design, called accumulate-and-reconcile, collects fragments in a scratch buffer and replaces them when the buffered event arrives. Two guarantees make that design safe.

The first concerns content. If you join the delta text in the order it arrived, grouped by `(event_id, index)`, the result is a prefix of `content[index].text` in the buffered event. It may be shorter than the full text.

The second concerns sequence. For any given `event_id`, a connection sends no more than one `event_start`, and the buffered event is the final item that connection delivers for that `id`. Once the buffered message has been handled, no stray delta for it will follow on that connection, so the scratch entry can be deleted.

The preview can fall short because delivery is best effort. A server under load may shed deltas for an event. The client then holds an unbroken run of text from the beginning, and no more deltas for that event come after it. The buffered `agent.message` is unaffected and arrives whole, which is why accumulated preview text must never be treated as the final answer.

Previews are also transient. Neither `event_start` nor `event_delta` is persisted. They exist on the live Server-Sent Events (SSE) stream alone, and they are absent from `GET /v1/sessions/{id}/events` and from every thread's event history.